**I want Claude Code to check tool versions freely, so I added `Bash(* --version)`. That only permits harmless version checks, right?**

Not quite. A leading `*` stands in for the program, so any program matches as long as the command ends in `--version`. Claude Code matches `node --version` with that rule, as you intended. It also matches `bash -c 'echo hi' --version`, because `*` covers any text including spaces, and `bash -c 'echo hi'` fits in its place.

The rule misses some real version checks too: `node -v` doesn't match, since the literal `--version` is absent. For something narrower, write the whole command with no wildcard, such as `Bash(node --version)`, which matches that one exact command.